Every new hire at a logistics startup trips over the same odd retry loop, and the senior engineer, Wen, keeps explaining it in chat. She wonders whether such quirks belong in the repository's guidance for Claude. The claude-md-improver skill's rubric says they do: its Non-Obvious Patterns criterion gives 15 points to a CLAUDE.md file that captures gotchas and quirks. That means known issues are documented, workarounds are explained, edge cases are noted, and unusual patterns come with a "Why we do it this way". A file with some patterns documented earns 10, minimal pattern documentation earns 5, and a file with no patterns or gotchas earns 0. Wen can record the retry loop, its workaround and the reason behind it. The skill is in the CLAUDE.md Management plugin.